**Should I add `TUNNEL_TOKEN` to the `mcp-proxy` service too? It feels odd that only one container gets it.**

Leave the proxy alone. In the Docker Compose deployment of MCP tunnels on Claude Platform (research preview), `cloudflared` is the only long-running container that receives `TUNNEL_TOKEN`, and it gets it as an environment variable read from the host. Export the value before you start the stack. Where the value comes from depends on how you installed:

```bash
# With programmatic access
export TUNNEL_TOKEN=$(sudo cat data/tunnel-token)

# Manual flow: the value copied from the Claude Console
export TUNNEL_TOKEN='eyJ...'

docker compose up -d
```

Use only the line that matches your flow. The compose file gives the variable no default, so repeat the export in every fresh shell and after a reboot.